**Q: "Archive" sounds like it merely hides a Claude Platform MCP tunnel from a list. Does it really kill the token? And can I script it?**

Archiving does more than tidy the list. When you archive an MCP tunnel on Claude Platform (research preview), the tunnel token is invalidated and the domain is detached. This is why archiving is a step in responding to a suspected breach, and it is also part of a normal decommissioning.

You have two ways to do it. In the Claude Console, open the **MCP tunnels** list and archive the tunnel there. Alternatively, archive it over the API, which suits a scripted workflow. In both the breach and teardown procedures, the tunnel stack is stopped before the tunnel is archived.